A release manager, Fatima, wants to state which tools the coding agent in her pipeline may use, and later she may add more command-line options. She looks for a place in the workflow step to write them.

In the Claude Code Base Action (`anthropics/claude-code-base-action`), Claude CLI flags go through the `claude_args` input, which passes additional arguments directly to the Claude CLI. The README's examples set the allowed tools with the `--allowedTools` flag on a single quoted line:

```yaml
claude_args: '--allowedTools "Bash(git:*),Read,Glob,Grep"'
```

When several flags are needed, the examples switch to a multi-line `claude_args: |` block with one flag per line:

```yaml
claude_args: |
  --allowedTools "Bash(git:*),Read,Glob,Grep"
  --max-turns 5
```

Fatima starts with the one-line form and moves to the block form when she adds a second flag.